**Q: I've evaluated plenty of integrations and I like to see the exact tool names first. Which tools does Gainsight (CS) in the Claude marketplace list?**

The Gainsight (CS) listing, which connects Claude directly to Gainsight CS, names 14 tools. In the listing's order they are `manage_cockpit_actions`, `manage_success_plan_actions`, `resolve_user`, `resolve_company`, `resolve_relationship`, `get_records`, `create_timeline_activity`, `fetch_timeline_activity_list`, `get_activity_types_config`, `get_object_metadata`, `get_picklist_values`, `fetch_cta_list`, `fetch_success_plan_list` and `run_query`. By prefix, four names begin with `get_`, three with `resolve_`, three with `fetch_` and two with `manage_`, while `create_timeline_activity` and `run_query` are the only ones with their prefixes.